**Finding out what server-side clearing removed**

With automatic tool-result clearing on the Claude API, the server decides when old outputs are dropped, and a developer may want to log each event. Two numbers matter for that: the count of tool uses cleared and the count of tokens freed. Both are reported in the response whenever the `clear_tool_uses_20250919` edit (used with the `context-management-2025-06-27` beta) fires. The place to read them is `context_management.applied_edits`.